Dropping a user from a role-based access control (RBAC) group sends DELETE `/v1/organizations/rbac_groups/{rbac_group_id}/members/{user_id}`. That path has two IDs, but the Anthropic Go SDK method accepts just one positional string, and it must be the user ID. Developers who have used `Members.List` or `Members.Add` should note the switch, because those methods expect the RBAC group ID in that position. The result is a `*anthropic.DeletedRBACGroupMember`, returned by `client.Organization.RBACGroups.Members.Remove`.

```go
// client is the SDK client, ctx is a context.Context, userID is a string
var body anthropic.OrganizationRBACGroupMemberRemoveParams
removed, err := client.Organization.RBACGroups.Members.Remove(ctx, userID, body)
```